**For our offboarding checklist, can I just write one rule about what happens to someone's Claude API keys once they're out of the organization?**

One rule won't cover it, since the result of removing a user depends on the key type. Your checklist needs four cases:

- **Personal keys** stop working when their user is removed from the organization.
- **Service account keys** keep working even if the removed user created them. They stop working if their service account is archived.
- **Workspace API keys** keep working.
- **Keys in the Claude Code workspace** are each bound to the member who created them and stop working when that member is removed.

If you remove members through the Admin API, check that each removal request succeeds, because a failed one leaves the access in place.